A podcast-production tool lets the server decide which agent actions are fine, so its developer never built an approval screen. Now a session has stopped halfway through renaming episode files and is waiting for something.

Under the `auto` permission policy in Claude Managed Agents, the server does not always arrive at a verdict. The "pauses" outcome occurs when it reached no determination. The session then pauses exactly as under `always_ask`, the policy that holds calls for approval: it emits `session.status_idle` with `stop_reason.type: requires_action` and waits. (With async tools, only the asking call waits and that idle event might not come.)

The client resumes work by sending a `user.tool_confirmation` that carries the triggering event's ID:

```json
{ "type": "user.tool_confirmation", "tool_use_id": "sevt_abc123", "result": "allow" }
```

Sending `"result": "deny"` rejects the call instead. The tool needs an approval path even with `auto` set.